**Monitoring (Defense Access for Individuals)**

Monitoring is a term of Defense Access for Individuals in Anthropic's Cyber Verification Program (CVP), and it applies where the grant is held by an individual. All traffic under the grant is retained and monitored. Zero data retention is not available for it. Because individuals are eligible only for Defense Access, the term covers every individually held grant in the program.